Stopping one user from listing or replaying someone else's conversations is a production step that the Chat SDK × Claude Managed Agents quickstart leaves to the developer. Two functions need a filter, `listSessions` and `ownedSession`, and both need something to filter on. The quickstart's advice is to store the resolved user ID at session creation, placing it in the session's `metadata`.